**Q: I generate my Claude Code mod's JavaScript with a tool, and the output nests blocks very deeply. Does Claude Code care how deep the source code itself goes?**

Yes. In one file of a hooks module, scopes can be nested inside one another at most 2,000 deep. Scopes include functions, blocks, and loops. The hooks module is the mod's entry point, such as `hooks/register.js`, which exports `register(on, options)`.

The limit measures scopes nested inside one another and is counted for one file, so scopes that sit side by side don't add to the depth. It is also separate from the nesting limits on data, such as the 32 levels allowed in a UI tree. Check that your generator's output stays within 2,000 nested scopes.